# CLAUDE.md: Team Knowledge as a File for Claude Code

Every engineering team carries knowledge that never appears in the code itself: how the project is built, which conventions count, how the parts fit together, and which errors come up again and again. Traditionally that knowledge has lived in two places, the heads of experienced engineers and the team wiki. CLAUDE.md moves it into a file that Claude, working as an agent in Claude Code, reads when each session begins.

The test for what belongs in CLAUDE.md is the new joiner. Whatever context a person arriving on the team would need is the context the file gives Claude. That covers four kinds of material: conventions, commands, architecture, and the mistakes the team sees most often.

An example in Claude Academy's AI-native SDLC playbook follows the same division. It is a markdown file written for the repo of an insurer's customer portal, and under its title it has four headings, each followed by a few short bullets:

```markdown
# Claims portal
## Commands
## Conventions
## Architecture
## Things Claude gets wrong
```

CLAUDE.md is not written once by one author and then left alone. The whole team maintains it, and it is revised whenever a mistake is made.

The cost of starting is small. No prerequisites have to be met first. A team needs a repo, an installation of Claude Code, and one engineer who knows the codebase well.